External sharing is a setting found in Organization settings > Artifacts on Claude Team and Enterprise plans. Organization Owners use it to decide whether people can share Claude Docs with "Anyone with the link", the option for sharing a doc by link. Anthropic described this control in the Claude changelog on Dec 14, 2026, when it announced that most new docs shared this way open without a Claude account.